A developer building a code-review bot in Rust has created a Claude Managed Agents session and now needs to talk to it, but guessing import paths keeps producing compile errors. In the Rust SDK, the Managed Agents methods are beta and sit under `client.beta()`, which adds the beta header itself. The handle for a session's events comes from `client.beta().sessions().events()`, and its types live in the module of that resource, `anthropic::types::beta::sessions::events`.

`BetaManagedAgentsStreamSessionEvents` is what the stream delivers, and `BetaManagedAgentsEventParams` is what you send. `BetaManagedAgentsAgentEvaluatedPermission` holds a tool call's permission, `BetaManagedAgentsUserToolConfirmationResult` holds your allow or deny answer, and `EventSendParams` wraps a send request. Aliases keep the long names readable:

```rust
use anthropic::types::beta::sessions::events::{
    BetaManagedAgentsAgentEvaluatedPermission as Permission,
    BetaManagedAgentsEventParams as UserEvent,
    BetaManagedAgentsStreamSessionEvents as Event,
    BetaManagedAgentsUserToolConfirmationResult as Decision, EventSendParams,
};

let events = client.beta().sessions().events();
```